**Q: We run Slack Enterprise Grid. What's the overall sequence for setting up Claude Tag, and who does each part?**

On Enterprise Grid, installing the Claude app takes two Slack actions instead of one, followed by a pairing step on the Claude side:

1. A Slack Org Owner or Org Admin installs the Claude app once for the entire Slack organization.
2. A Slack Org Owner or Org Admin adds the installed app to each workspace where people will use Claude.
3. An Owner in your Claude organization pairs the whole Grid, linking it to that organization, with a single Grid-wide pairing code.

If some workspaces already installed the app on their own, leave those installations in place, because uninstalling the app from a workspace deletes that workspace's Claude data.